`RequireTls`, `OnlyThisStacksAnthropicRoles` and `NoAnthropicRoleUnderAPath` each deny `s3:*` on an Enterprise Frontier Safeguards (EFS) customer-held Amazon S3 bucket and its objects. `RequireTls` fires when `aws:SecureTransport` is `"false"`. `OnlyThisStacksAnthropicRoles` blocks any `anthropic-efs-*` role other than `anthropic-efs-${RoleDigest}-*` (RoleDigest is the stack's 20-character value) in the bucket's own AWS account. `NoAnthropicRoleUnderAPath` blocks callers matching `role/*/anthropic-efs-*`. A customer role that needs the bucket, for example the one deploying the CloudFormation template, should have `anthropic-efs-` in neither its name nor its path.